**Do I need to reserve GPU time just to run the developability checks on my Binder Gauntlet designs?**

No. Binder Gauntlet is the skill in Anthropic's `anthropics/life-sciences` GitHub repository for designing and checking de novo miniprotein binders, and its developability checks reference states that everything in it runs on CPU in seconds per design. The checks use open tools only: python, biopython, freesasa (or biotite/prody) and DSSP. Two inputs are needed for each design, namely the amino acid sequence and a model of the binder–target complex, which can be either the designed model or a re-predicted one. The skill's quickstart does call for a machine with a GPU for the design run.